**I'm about to block `uploads.example.com` in one Claude Tag Bundle. Could that affect credentials for that host, including in our other Bundles?**

It can stop new ones. When any of your Bundles blocks a host on port 443, an attempt to add a credential for that host fails with `credential_host_restricted`. A block entry (a domain entry that refuses Claude's requests) matches every port by default, which includes 443.

Credentials that already exist for the host are handled by the order of precedence instead. When several entries or credentials match a request, a channel's Bundles come ahead of its workspace's, and a block entry wins at the same level. These rules belong to the Claude Tag API, which is in beta and available to Claude Enterprise organizations only.